**Q: I've used the Claude Platform SDKs for years. Which SDK method fires a Claude Code routine, and does it count as Claude Platform usage?**

There is no such method, and it isn't billed that way. The routine fire endpoint, which starts a run of a saved routine in Claude Code on the web, belongs to the Claude Code product surface and differs from the Claude Platform APIs:

- **SDKs:** it has no SDK support, while the Platform APIs are available in all client SDKs. Call it directly over HTTP.
- **Billing:** it counts as Claude Code subscription usage on claude.ai rather than Claude Platform usage.
- **Paths:** it lives under `/v1/claude_code/...` instead of the general `/v1/...`.
- **Stability:** it is experimental, whereas the Platform APIs are stable or in standard beta.